In the Claude API's browser use tool (`browser_toolset_20260801`), the `state_changes` array of a `browser_state` block also carries file downloads. `browser_state` is the structured block an application adds to a tool result to report tabs and side effects. When a click or navigation triggers a download event, the application adds an entry on the result of the call during which the event happened:

```json
"state_changes": [
  {
    "type": "download_started",
    "download_id": "dl-1",
    "url": "https://example.com/pricing/price-list.csv"
  }
]
```

The API converts each entry into one line of text for Claude, so the application's own result text can leave the download unmentioned.